**Q: How should I capture a database error so that I can pass it back to Claude instead of crashing my script?**

Catch the exception and return its text. The Claude Cookbook's Text to SQL guide (Python, September 23, 2024) wraps its query-execution helper, `run_sql`, in a function that always returns three values: a success flag, the result and a feedback message.

```python
def execute_sql_with_feedback(sql):
    try:
        result = run_sql(sql)
        return True, result, "Query executed successfully."
    except Exception as e:
        return False, None, str(e)
```

A query that runs yields `True`, its result and the fixed success message. One that raises an exception yields `False`, `None` and the error as a string. The guide's retry loop inserts that string into the next prompt so that Claude can analyze the error and correct the SQL.